Before copying any sample code, a contractor pauses. He is prototyping an autonomous scheduling assistant for a dental-supply distributor whose Claude access runs through Google Cloud, and the first instruction he sees is to open an account.

The quickstart examples for Claude Managed Agents (beta) use the Claude API. That path begins with a Claude Console account, created at https://platform.claude.com/, or with signing in to an existing one.

His client is on a different path. Users of Claude Models on Google Cloud (Anthropic managed) follow that platform's own setup steps instead, read its guidance on making requests, and adapt the examples. The same rule holds for Claude Platform on AWS: its setup steps replace the Claude API ones, and the examples need adapting. For a personal experiment directly on the Claude API, the contractor would use the Console account and the examples as written.